A homepage on `app.example.com` paired with a redirect URI on `auth.example.com` fails the usual publishing rule for a Linked billing app in the Claude Platform OAuth beta, since each URI has to use the homepage's hostname (minus a leading `www.`) or a subdomain of it. The pair is allowed if your organization's already-proven domains cover the homepage and all redirect URIs that aren't local. URIs on `localhost`, `127.0.0.1`, and `[::1]` can stay as they are. One other prerequisite has to be met as well: you can't publish without client authentication in place.